A role in a Claude Team or Enterprise plan account is the setting that decides what an individual can see and do there. Four roles come built in: User, Admin, Owner and Primary Owner. Each one is provisioned with its own permissions, covering areas such as billing, chats, integrations, membership, security controls and usage analytics. Enterprise plans also support custom roles, and members set to "Custom roles" get no built-in permissions.